Jonas builds a mobile app and has Claude Code drive a simulator while testing. Browsing the team's logs, he spots the address of an unreleased page and his app's bundle identifier, although nobody turned on logging of tool arguments.

Nothing is misconfigured. Claude Code's OpenTelemetry export omits tool arguments by default, but the mobile simulator action event is an exception. It includes some arguments whether or not `OTEL_LOG_TOOL_DETAILS` is set. A URL's host and path appear in `sdk_host.url`, and an app's bundle identifier appears in `sdk_host.bundle_id`. Those two are examples, so other arguments can be present.

Leaving the variable unset won't remove these values. Jonas asks whoever runs the telemetry backend to filter or redact the attributes there as needed.